**Q: We run Claude Code through Amazon Bedrock, and some teammates are on Windows. Can everyone use background watching?**

Check two things. First is the version: the Monitor tool, which does the background watching, requires Claude Code v2.1.310 or later on Amazon Bedrock, Claude Platform on AWS, Google Cloud's Agent Platform, or Microsoft Foundry. The same minimum holds when `DISABLE_TELEMETRY` or `CLAUDE_CODE_DISABLE_NONESSENTIAL_TRAFFIC` is set. This requirement applies when feature-flag fetching is off.

Second is the shell on Windows: Monitor is available there only when Git Bash is installed, so your Windows teammates need it.